A market researcher capped each answer in her bulk Claude job at 1,000 tokens. Most results report fewer tokens than that, but a few that used web search report more, and she suspects a bug.

Both outcomes match how `max_tokens` works in the `params` of a Message Batches API request (`POST /v1/messages/batches`). The parameter sets the maximum number of tokens to generate, and the model may stop before reaching it, which explains the short results.

The long results come from the scope of the limit: it applies to each call to the requested model. A request that uses server tools, such as the web search tool, can call the model more than once, so `usage.output_tokens` can exceed `max_tokens`. If she decides to raise the cap, she should check her model first, because the highest allowed value differs from one model to another.